# Troubleshooting: missing or surprising fields in Claude Code Security activities

These entries concern activities returned by the Compliance API endpoint `GET /v1/compliance/activities`.

**A `claude_code_security_scan_project_updated` entry has no `access_via`.**
The `access_via` field records how the actor was authorized to change the scan project. It is left out when no project relationship was involved, meaning the project's creation or an automated change. It is also left out of events recorded before the field was introduced. Check whether `action` is `"created"`, and treat the field as optional in your parser.

**A `claude_code_security_scan_project_visibility_updated` entry has no `access_level`.**
The `access_level` field states what organization members were granted, either `read_only` or `full`. It is only set when the project was shared, so an entry whose `action` is `"unshared"` has no level to report.

**A `claude_code_security_scan_run_updated` entry has an `action` that my code rejects.**
This activity (the `ClaudeCodeSecurityScanRunUpdated` object) records that a single scan run was archived, unarchived, or resumed after a billing pause, but its `action` has six possible values: `"archived"`, `"created"`, `"migrated"`, `"resumed"`, `"unarchived"` and `"unspecified"`. Code that accepts only three of them needs the full list.

**The `scan_id` on a scan run entry does not match the run's canonical scan.**
A run's canonical scan is the one with `run_index=0`. On `claude_code_security_scan_run_updated`, however, `scan_id` holds the tagged ID of whichever scan the request named. An archive or unarchive request can name any scan in the run, so the ID may differ from the canonical one. When a run is resumed, `scan_id` is the scan that was paused. A lookup keyed only on canonical scan IDs can therefore miss these entries.